Spotting bottlenecks visually is the job of a cumulative flow chart, an area chart of status over time stacked by status category, in the JIRA-like Canopy app. Alongside it, pie charts split issues by type, priority, assignee or label, and a click on a slice filters the board. A sprint report gives a commitment accuracy percentage and lists what was completed, carried over, added and removed. Together with burndown and velocity charts, these form the reports dashboard of `prompts/canopy/BUILD_PLAN.md` in Anthropic's archived anthropics/riv2025-long-horizon-coding-agent-demo repository.